A customer of a printer ink store was told by the chat helper that a cartridge was in stock with free returns. Neither claim came from the store's systems, and the developer's patch is a script that double-checks replies afterward.

The shopping agent in Claude for commerce, an open-source reference blueprint, treats this as a grounding problem, meaning that answers must rest on retrieved data. It applies two rules.

The first concerns what the agent says: products, prices, availability, and store terms are stated only from tool results present in the conversation. The stock status and return terms would need to come back from a tool before being quoted.

The second concerns the cart: a write accepts only a product ID that a catalog tool or an order tool returned in that same session. An ID that neither kind of tool returned in the session is not accepted.